A pull request for a property-management agent changes one string, the model ID, and the reviewer asks what else an upgrade from Claude Fable 5.1 could disturb.

The November 9, 2026 release notes listed four changes that could break code on Claude Fable 5.2 and Claude Mythos 5.2:

1. With `prefix_mismatch_behavior` unset, a request that failed the prefix check got a 400 error on every account, so code that changes `system`, `tools`, or earlier messages needed review.
2. No other model read their thinking blocks, so the API dropped them on a model switch, with no error.
3. The `computer_20251124` tool returned a 400 everywhere except Amazon Bedrock; the replacement was the computer use toolset.
4. As advisor tool executors, they accepted only Claude Fable 5.2 or Claude Mythos 5.2 as advisor; others returned a 400.